**The `cc-sdk-tutorial` kernel**

`cc-sdk-tutorial` is the name under which the Claude Agent SDK recipes in Anthropic's claude-cookbooks repository register their virtual environment as a Jupyter kernel. Its display name is "Python (cc-sdk-tutorial)". Registration is the third setup step, following `uv sync`, and it makes the environment usable in the notebooks:

```
uv run python -m ipykernel install --user --name="cc-sdk-tutorial" --display-name "Python (cc-sdk-tutorial)"
```